Refunds at a ferry company need a supervisor's approval. The developer who lets Claude operate the desktop ticketing program shows an approval prompt between turns, assuming that a refund takes several exchanges. One morning the amount was typed and the confirm button clicked before any prompt appeared.

The computer use toolset (`computer_toolset_20260801`) allows batch actions: one Messages API response can hold several `tool_use` blocks, such as `left_click`, `type` and another `left_click`, which the application runs in order. A batch can therefore complete a multistep action within a single turn.

An application that asks a human to confirm consequential actions, such as completing a financial transaction, should make that check before each block runs. For the ferry company, the approval step moves inside the loop over `tool_use` blocks, ahead of the code that performs each block's `input`. Every block still needs a `tool_result` in the next `user` message.